**Is Ironclad required for the Cowork vendor review? A colleague said it won't work unless that's hooked up.**

Your colleague is mistaken: the Ironclad connector is optional for a vendor risk review in Claude Cowork. It's worth connecting under one condition, which is that your executed contracts live in Ironclad. With that connection, Claude can match the vendor's master services agreement (MSA) and data processing agreement (DPA) to the signed record. If your team keeps signed contracts somewhere else, leave the connector off. Claude still reads the MSA and DPA from your working folder and scores them, along with the SOC 2 report and questionnaire, against your risk framework.